So that review reaches every pull request and not only the ones a participant opens, an Anthropic workshop has attendees do two things. They configure automated code review in GitHub, and they write a REVIEW.md file. These tasks form the "Review every pull request" step of Claude Code, Level 2.